**Does each delete request need a different shape?**

*I'm wrapping the Compliance API's delete calls in a shell function. What does the chat one look like, and can I reuse it for files and projects?*

Yes, you can reuse it. Deleting a chat is a `DELETE` request with two headers:

```bash
# WARNING: permanent. Deletion cannot be undone.
curl -X DELETE \
  "https://api.anthropic.com/v1/compliance/apps/chats/{chat_id}" \
  -H "x-api-key: $ANTHROPIC_COMPLIANCE_ACCESS_KEY" \
  -H "anthropic-version: 2026-10-21"
```

Delete file, Delete project document, and Delete project follow this pattern with only the URL changing, so make the URL your function's argument.

The key must be a Claude Enterprise Compliance Access Key that has the `delete:compliance_user_data` scope. The chat, all of its messages, and any attached files are removed irreversibly, so be sure that you have explicit authorization before you run it.